**Could someone show a minimal Python body for the page-loading method of a Claude browser driver?**

That method is `navigate`, and in Anthropic's example for the Python SDK's browser toolset class (beta) its body is two statements. It asks the backend, your wrapper around a browser automation library, to go somewhere, then reports the resulting URL, status and title:

```python
def navigate(
    self, context: BetaToolsetCallContext, input: BetaBrowserNavigateInput
) -> BetaBrowserNavigateResult:
    page = self.backend.goto(input.url, input.tab_id)
    return BetaBrowserNavigateResult(
        url=page.url, status=page.status, title=page.title
    )
```

The real work sits in `goto`. `input.url` is not always an address: it can be `"back"`, `"forward"` or `"reload"`, or a URL that your URL policy allowed, written as Claude wrote it. Your backend has to handle each of those cases.